An iPhone app developer wants to read a long reply from Claude at full width while keeping an eye on his simulated phone. Until now he has been closing the simulator pane and reopening it every few minutes.

Claude Desktop v4.23118.0 (2026-11-05) added a Minimize button to the Terminal, Browser and iOS Simulator panes in Code. When he presses it, the pane stays as a small live view in a corner of the chat, or in the session rail when the rail is shown. From there he can expand the pane again or close it. In a corner of the chat he can also move and resize the small view. At that release the Minimize button was not yet available in third-party deployments.